Claude Cowork's built-in browser lets users stay signed in to their sites by bringing logins over site by site. On macOS, the logins can come from Chrome, Edge, or Firefox. On Windows and Linux, they can come from Firefox. Three kinds of sites are left out unless the user chooses to include them: banking, email, and single sign-on sites.